Where you create an admin key depends on how far it must reach. claude.ai produces a key for one Claude Enterprise organization. A key that spans every organization under a parent enrolled in Centralized Management is created somewhere else, and it's deleted in that same place: https://admin.claude.com/api-keys, the API keys page under **Identity and access** on admin.claude.com.